Opus Growth is a plugin listed in the Claude marketplace for managing online advertising through conversation with AI. Its listing names nine ad platforms that a user can manage this way: Google Ads, Meta Ads, Microsoft Advertising, TikTok Ads, LinkedIn Ads, ChatGPT Ads, Apple Ads, Snapchat Ads and Reddit Ads. The listing page carries an "Add to Claude" link.